**Questions and Answers About Publishing with Docfarm**

**What can be published through Docfarm?**
Docfarm is a plugin in the Claude marketplace. Its listing mentions web pages, slides, proposals and dashboards built with Claude, and says Docfarm turns that content into a secure link that can be tracked.

**Does the link last?**
The listing describes the URL as permanent and shareable. A user can instruct Claude to generate a document into such a URL.

**Which tools cover hosting and tracking?**
For hosting and uploads, the plugin has `host_html_content`, `get_upload_url` and `finalize_upload`. For links and status there are `get_doc_url`, `get_share_link` and `get_doc_status`. Tracking is covered by `get_tracking_snippet` and `track_html_page`.

**Who is Docfarm meant for?**
Four groups are named. Agencies and creators distribute media kits, templates, pitches and help docs with one permanent link. Founders send pitch decks and investor updates and see which page draws the most or least attention. Sales teams share presentations and RFP responses. Consultants co-edit findings and rebuild old decks as mobile-responsive pages.

**Does Docfarm do anything with past results?**
Its listing claims so. Over time, the system is said to pick out winning content, benchmark it across the organization, and propose higher-performing versions of existing templates.